**The path from server to model in self-hosted Claude Managed Agents**

A self-hosted Claude Managed Agents server makes model calls to an inference provider, and those calls may cross a proxy or a model gateway on the way. For a deployment upgrading from 0.16.0 or earlier, four behaviors of these intermediaries can make the new release's model calls fail. Two belong to proxies and are corrected at the proxy where possible. Two belong to `anthropic-messages` model gateways and are handled in the server's settings.

*Proxies.* The first problem is a proxy that inserts `cache_control` into model calls; that behavior has to be switched off. The second is a proxy that filters requests to the Claude API. Such a filter must permit one header, `anthropic-beta`, and one field, `thinking.block_binding`. An operator who can't get both permitted turns off earlier thinking instead.

*Gateways.* An `anthropic-messages` gateway may reject streaming, and the remedy is to set `inference.gateway.streaming` to `false`. It may also reject web tools, in which case every `web_tools` setting must be deleted.

The last remedy changes what agents can do, and it affects two groups differently. An agent that names a web tool and leaves that tool on is refused by the server. Any other agent loses the web tools, and no error reports the loss.

| Intermediary behavior | Remedy |
|---|---|
| Proxy adds `cache_control` | Turn the behavior off |
| Proxy filters Claude API requests | Allow `anthropic-beta` and `thinking.block_binding`, or turn off earlier thinking |
| Gateway rejects streaming | `inference.gateway.streaming` set to `false` |
| Gateway rejects web tools | Delete every `web_tools` setting |